**Q: Does Anthropic's intro webinar on Claude Cowork cover how to phrase a request, or only which jobs to delegate?**

It covers both. "Claude Cowork in an Hour: Where do I start?" presents a few tasks worth handing off to Claude Cowork and explains the pattern that makes a task a good fit, so that viewers can spot further candidates on their own. The webinar also shows what a good ask looks like. Viewers see the difference between a prompt that gets them something usable and one that hands the work right back to them. Anthropic says this part includes the small details that turn "here's a rough start" into "here's the thing, done."